Tool search on Google Vertex AI was improved in Claude Code version 2.1.221. The release re-enabled the feature on that platform for a stated range of models: Claude 4.5-generation models and newer ones. The changelog entry names no earlier generation as covered by the change.